List cost and contracted price are separate numbers in Claude Managed Agents, and a session budget follows only the first. List cost is the session's consumption priced at public list rates, with no negotiated discount applied. An organization with a discount therefore sees a session reach its cap when the list-price total gets there, and no later. What that organization is billed for the session may be lower than the list cost that triggered the pause.